**`dir`, `limit` and `offset` for `getSessionMessages()`**

`getSessionMessages()`, the TypeScript Agent SDK function that reads messages from a past session transcript, accepts three options for locating and slicing the result. `options.dir` is the project directory in which to find the session, and omitting it makes the function search all projects. `options.limit` is the maximum number of messages to return. `options.offset` is the number of messages to skip from the start. All three default to `undefined`.

```typescript
import { getSessionMessages } from "@anthropic-ai/claude-agent-sdk";

async function read(sessionId: string) {
  return getSessionMessages(sessionId, {
    dir: "/path/to/project",
    limit: 20,
    offset: 40
  });
}
```